# Decision guide: four policy choices before leaving Claude Enterprise

Claude Desktop on 3P runs the Claude desktop app on your own cloud provider or LLM gateway. Some Claude Enterprise arrangements don't carry across, so admins should settle these questions before the pilot.

**Do some people work mainly from a phone, tablet, or browser?**
Neither the Claude mobile apps nor claude.ai in a browser is part of Claude Desktop on 3P. List the users who rely on them, with executives on phones and tablets as a typical case, and decide whether they keep Claude Enterprise seats.

**Do you use restricted models or access programs?**
Three paths are open:

- Turn them on for the cloud account.
- Keep some Claude Enterprise seats for that work.
- Stop using them.

If you hold an access program grant, link the cloud account in the Verification Portal and turn on access. Build the lead time into your schedule.

**How often should Claude ask permission?**
Work this out with your security team before rollout, covering Auto mode, bypass permissions mode, and the tools that always ask. A rule that demands approval for every action carries its own risk: users may start clicking through prompts they haven't read. Choose the specific actions that need a prompt.

**Are any users on legal hold?**
Conversation history, projects, and memory in Claude Desktop on 3P are stored on each user's computer, so retention is a device question. For users on hold, set the chat, Cowork, and Code retention periods to 3650 days. Don't plan around the `sessionRetentionHold` setting, which stops working on December 17, 2026.